After checking a name for his coffee roastery in Manchester, Tom is told that he needs professional advice, but he has never hired anyone for legal work and doesn't know where to look.

The non-lawyer gate of the `clearance` skill, the first-pass trademark triage in the ip-legal plugin of Anthropic's claude-for-legal repository, points users to their professional regulator's referral service as the fastest starting point for finding a licensed attorney, solicitor, barrister or other authorised legal professional. For England & Wales, that means the SRA or the Bar Standards Board. In the US it is the state bar. In Scotland, Northern Ireland, Ireland, Canada or Australia it is the Law Society, and elsewhere the jurisdiction's equivalent. The gate also notes that INTA, the International Trademark Association, maintains a member directory of registered trademark practitioners.